A consultant has finished scanning a client's repository and is about to email the results. One entry in the list has a notice where its title should be, and she is unsure whether to send the files anyway.

She should hold them back. In the `claude-security --tui` view of the Claude Security plugin for Claude Code, a finding is a flaw that verifier agents confirmed. If its title reads "Not shown: the report can still hold credential values", the step that removes credentials did not complete, and secrets may remain in the report.

The report files should not be shared in that state. After she closes the view, the command prints their paths. She has to go through the files and remove each password, key and token before sending anything.